The iMessage plugin for Claude Code works with two local mechanisms on macOS, one for each direction of a conversation. On the reading side, it opens the Mac's local chat.db directly. On the sending side, it delivers replies through AppleScript. Its marketplace listing describes this bridge to iMessage as "fully local," involving no external servers and no tokens.